A game studio tracks its mobile title and its web title in two separate Amplitude projects. Devon, the admin, gave Claude one set of keys, and now Claude can report on the mobile game but not on the web game.

This is how the API key route of the Claude Tag Amplitude connector works. It uses two keys from one Amplitude project: the project's API key and a secret key. The connector sends them with HTTP Basic authentication, the API key as the username and the secret key as the password.

Keys belong to a single project, so each credential reaches one project's data. An organization with several Amplitude projects needs a key pair and a credential for each. Devon gets the web project's API key, generates a secret key there, and adds a second credential, restricting it to `GET` requests like the first.